The Model pricing listing gives Claude Haiku 5.5's rates on the Claude API, and it is the rate reference offered for risk detection in self-hosted Claude Managed Agents. Haiku 5.5 is the relevant model because each risk detection review calls it. Those listed rates describe the Claude API. The review calls themselves pass through the server's inference provider, and the provider is the one that bills them.